Zero rows come back every time a translation agency's data engineer joins flagged-message files against her table of workspaces, which is keyed on IDs that start with `wrkspc_`.

The files are Transcripts from Enterprise Frontier Safeguards (beta): JSON copies of the messages in a Safety Case, which is Anthropic's request to investigate them. A Transcript's `workspace_uuid` holds the workspace's UUID, not its `wrkspc_` ID, so those keys won't match. It's `null` if the message names no workspace.

Her loader should expect these fields:

- `id`: the message ID
- `request` and `response`: the message in Messages API format. `request` includes the `metadata` she sent, which holds `user_id`, and `response` can be `null`.
- `request_time`: when Anthropic recorded the message
- `organization_uuid` and `workspace_uuid`: who sent it
- `source`: where the message came from
- `schema_version`: the format's version